**Q: I assumed the Vertex AI course on Claude Academy has just one exam at the very end. Is that right? And is there anything to show for finishing?**

There are more checkpoints than that. "Claude with Google Cloud's Vertex AI" on Claude Academy has 9 quizzes in total. Eight of them close the eight topic sections: accessing Claude with the API, prompt evaluation, prompt engineering techniques, tool use with Claude, Retrieval Augmented Generation, features of Claude, Model Context Protocol, and agents and workflows. The ninth is the final assessment quiz, which sits in its own Final assessment section. As for something to show, the course lists a completion badge after the final assessment.